**Q: Shortest path to converting a Vi-CELL BLU CSV to ASM in Python?**

Follow the quick start of the instrument-data-to-allotrope skill, which is part of the bio-research plugin in Anthropic's anthropics/knowledge-work-plugins repository. It begins by installing the requirements:

```bash
pip install allotropy pandas openpyxl pdfplumber --break-system-packages
```

Next it imports `Vendor` and `allotrope_from_file` from the allotropy library and converts the file to Allotrope Simple Model (ASM) format:

```python
from allotropy.parser_factory import Vendor
from allotropy.to_allotrope import allotrope_from_file

asm = allotrope_from_file("instrument_data.csv", Vendor.BECKMAN_VI_CELL_BLU)
```

The call takes the file name first and the vendor second. Here `Vendor.BECKMAN_VI_CELL_BLU` identifies the Vi-CELL BLU cell counter, and the converted result is stored in `asm`.